**Q: A teammate told me Haiku models can never be the advisor in the advisor tool. True?**

That holds for Claude Haiku 4.5 but not for Claude Haiku 5.5. In the Claude API's advisor tool (beta), the executor is the model carrying out the task and the advisor is the model it asks for guidance.

Claude Haiku 4.5 is executor-only. No executor accepts it as an advisor, and it can't advise itself.

Claude Haiku 5.5 (`claude-haiku-5-5`) can take either role. As an advisor it works with five executors: Claude Haiku 5.5, Claude Sonnet 5, Claude Opus 4.6, Claude Sonnet 4.6 and Claude Haiku 4.5. Pairing it with an executor such as Claude Opus 4.8 returns a `400 invalid_request_error`.